**Q: What's wrong with the model ID in the demo's `docker-compose.yml`? It looks like a normal Claude name to me.**

The trouble is its format. According to LEARNINGS.md in Anthropic's archived riv2025-long-horizon-coding-agent-demo repository, `docker-compose.yml` held a `claude-opus-4-5` ID in a non-Bedrock format with no `us.` prefix, and that format is not valid for Bedrock cross-region inference profiles. Compare it with the value in the Makefile's `DEFAULT_MODEL` and the `bedrock_entrypoint.py` fallback:

```
claude-opus-4-5-XXXXXXXX          (docker-compose.yml)
us.anthropic.claude-opus-4-6-v1   (Makefile, bedrock_entrypoint.py)
```

The X characters are a placeholder used in LEARNINGS.md. The file recommends treating the Makefile's `DEFAULT_MODEL` as canonical and updating `docker-compose.yml` to match it.